**Q: During our rollout, most traffic goes to Claude Fable 5.2 in fast mode and some still goes to Claude Opus 4.8. One shared function builds both requests, and the Opus calls now fail. What broke?**

The likely cause is the shared builder copying `speed: "fast"` into every Messages API request. Fast mode is available on Claude Fable 5.2 but not on Claude Opus 4.8, which returns an error when a request sets `speed: "fast"`. Add the field only when the target is `claude-fable-5-2`, and leave `speed` out of anything addressed to `claude-opus-4-8`. Check your retry path too: a retry that resends a Claude Fable 5.2 request body to Claude Opus 4.8 has to drop `speed` first.